Twenty MCP servers is the most that one agent can declare in the Claude Managed Agents beta, and no two may share a name; that cap applies to `mcp_servers`. The ceiling of 500 belongs to `skills`, and the ceiling of 256 belongs to `tools`. For key-value annotations on the agent, there is room for 16 pairs, with keys no longer than 64 characters and values no longer than 512. Those pairs live in the `metadata` field of the CreateAgent body.